**Looking back at how an assistant changed**

On Monday, a support lead notices that the team's automated assistant answers differently than it did last week. The developer, Sipho, has been saving dated copies of its setup in a folder, but several are missing.

The assistant is a Managed Agents agent, and the Anthropic Python SDK can list an agent's versions. The method is in the beta namespace: `client.beta.agents.versions.list(agent_id, **params)`. The agent's ID comes first, and `**params` stands for further request parameters passed as keywords.

```python
# client is the Anthropic Python SDK client
versions = client.beta.agents.versions.list(agent_id)
```

It calls GET /v1/agents/{agent_id}/versions and returns `SyncPageCursor[BetaManagedAgentsAgent]`, a paginated result. Each item has the type `BetaManagedAgentsAgent`, which `client.beta.agents.retrieve` also returns, so Sipho can reuse the code he already has for printing a single agent.